An operations engineer named Tomasz looks after a shared machine where a scripted Claude Code job sometimes eats more and more memory until it crashes or gets killed. The job runs `claude -p --input-format stream-json`, a non-interactive mode in which a program writes JSON messages to stdin, and the installed version is older than v2.1.257.

The version explains the symptom. Before v2.1.257, Claude Code buffered stdin input that contained no newline without any limit, so memory kept growing until the process crashed or was killed.

From v2.1.257 on, the same input ends in a clear failure. After more than 268,435,456 characters with no newline, Claude Code prints `Error: stream-json input carried over 256M characters with no newline` to stderr and exits with code 1. On either version, Tomasz should inspect what the job pipes in, because each message must be one newline-terminated JSON line.